**Q: My logins live in 1Password. When Claude in Chrome hits a login page mid-task, can it get past it? And would it see my password?**

It can get past the page, and it doesn't see the password. When a Claude in Chrome task requires signing in, Claude can request the login from 1Password rather than halting at the login screen. Each request needs your approval with biometrics. 1Password then fills the credential directly, so Claude never sees your password or your one-time code.

This integration is called 1Password for Claude, and it is in beta on macOS.